**Which of your customers can receive zero data retention?**

A customer of yours qualifies when it has a direct agreement with you and also satisfies the eligibility criteria set by Anthropic. Meeting Anthropic's criteria without that direct agreement is not enough, and neither is the agreement alone. If you build on Claude Platform and plan to pass zero data retention (ZDR) on to these customers, you need to find out who qualifies first, for the models where the requirement applies. That work is called the end-customer ZDR eligibility check.